`user.interrupt`, sent through the TypeScript SDK, is how a Claude Managed Agents (beta) app implements "stop", "nevermind" or "cancel":

```ts
await client.beta.sessions.events.send(sessionId, {
  events: [{ type: 'user.interrupt' }],
});
```

The agent halts in the middle of its task, unless the session is paused at its budget, where the call does nothing. The agent never reads the interrupt as a message. To change its direction, send a follow-up `user` event describing what it should do instead.